**Is semantic retrieval over tools possible on the Claude API, or am I limited to regex and BM25 matching?**

It's possible if you supply the search. The two built-in tool search variants are regex and BM25, but you can define a custom search tool backed by embeddings, semantic search or another method that they lack. When Claude calls that tool, run your retrieval and reply with `tool_reference` blocks naming the matches:

```json
{
  "type": "tool_result",
  "tool_use_id": "toolu_your_tool_id",
  "content": [{ "type": "tool_reference", "tool_name": "discovered_tool_name" }]
}
```

The Claude API expands each reference into the full tool definition, the same way it does for built-in search. Every tool that you name must be defined in the top-level `tools` parameter, normally with `defer_loading: true`.